`rate_limit_event` is the stream message in the Claude Agent SDK for TypeScript that reports rate-limit state. Version 0.3.260 changed it to also re-emit during an exceeded window when 429 responses repeat. The repeats come about once per 30 seconds per limit window. The purpose was to let stream consumers refresh rate-limit state that had gone stale.